**Q: I've heard Opus 4.6 cracked a bug at bolt.new that the earlier model kept missing. What was the actual cause?**

A developer at bolt.new had a waterfall graph bug that had failed five-plus attempts with the previous model. During pre-launch early access, Claude Opus 4.6 diagnosed it on the first try, according to Anthropic's February 9, 2026 article. The model identified two problems. Eight parallel HubSpot API searches were firing simultaneously. In addition, other queries were bypassing rate-limit protection because they used raw fetch instead of the project's rate-limited wrapper. The case came from bolt.new's early testing, which combined its automated eval platform with hands-on stress testing.